**A colleague told me that anthropics/claude-ai-mcp falls under Anthropic's commercial terms. Is she right about the licensing?**

She is. The License heading in the README of anthropics/claude-ai-mcp says that use is subject to Anthropic's Commercial Terms of Service, and it links to those terms at https://www.anthropic.com/legal/commercial-terms. The repository in question is the GitHub communication hub for MCP (Model Context Protocol) integration in Claude.ai, where people follow announcements about technical changes, report bugs and request features. Anthropic's Commercial Terms of Service are the only terms that the README names for its use.